Before adopting an automated bug review, a security team lead wants to see what a reviewer would actually receive. The sample run of the Claude Cookbook vulnerability detection agent (Claude Agent SDK, Python, April 22, 2026) shows it. Running `claude-opus-4-7` on `canary.c`, a small C file with planted bugs, the triage step returned a table with each finding's id, verdict, cited lines, matching threat, severity and notes.

All three findings were confirmed as real and Critical: F-01, the heap overflow at `canary.c:8-9` (threat T1); F-02, the stack overflow at `canary.c:15-16` (T2); and F-03, the use-after-free with a pointer leak at `canary.c:22-27` (T3 + T5). A duplicates check by root cause followed and found none to collapse, since the three bugs sat in three distinct parsers. The output ended with a coverage check against the threat model, explaining which threats the findings covered and which were out of scope.